Three failures in one week looked alike to a garden-irrigation planner: each produced a `workflow_run.error`, and none matched a limit the developer knew. What followed the error differed each time.

A workflow run, in the Claude Managed Agents dynamic workflows beta (header `managed-agents-2026-04-01`), executes a program that an agent writes to run many agents. Beyond the stated limits on threads, agents, lifetime and open runs, the server applies other, unlisted limits and rules. All violations send `workflow_run.error`, and timing decides the rest:

- Over such a limit when the agent starts the run: the start is refused and there is no run.
- Over such a limit later: the run can end with `unknown_error`.
- A broken rule other than a limit, found after the start: the run can end with `program_error`.

The planner's handler should therefore allow for an error that has no run behind it.